`accumulate()` is the `MessageAccumulator` method in the Anthropic PHP SDK that takes one event of a Claude API stream, and it is called for every event in the loop. The accumulator comes from `MessageAccumulator::forMessages()` beforehand. After the loop, `isComplete()` is checked and `message()` returns the final message. Below, `$stream` is the return value of `$client->messages->createStream(...)`.

```php
use Anthropic\Lib\Streaming\MessageAccumulator;

$accumulator = MessageAccumulator::forMessages();
foreach ($stream as $event) {
    $accumulator->accumulate($event);
}
if (!$accumulator->isComplete()) {
    throw new RuntimeException('The stream ended early');
}
$message = $accumulator->message();
```